**Code review: a regenerate button that calls Claude Fable 5**

The chat app under review uses the Anthropic Python SDK. Its main send path goes through a client that has the beta refusal-fallback middleware, which retries a classifier-refused Fable 5 turn on Opus 4.8. The pull request adds this handler:

```python
from anthropic import Anthropic

def regenerate(messages):
    client = Anthropic()
    return client.beta.messages.create(
        model="claude-fable-5",
        max_tokens=1024,
        messages=messages,
    )
```

**Comment 1: this call has no fallback.** The handler builds a fresh client without the middleware and does not send the server-side `fallbacks` parameter either. Anthropic offers no account-level or session-level switch for the Fable 5 to Opus 4.8 fallback, so the main path's setup does not carry over. When a classifier blocks this call, it comes back as a refusal and nothing retries it.

**Comment 2: regenerating after a refusal repeats the refusal.** A user who was just refused and presses the button sends the same history to Fable 5. The refused content is still in that history, so the block triggers again. On `stop_reason: "refusal"`, the retry should go to the fallback model, and the router needs a separate indicator that keeps the rest of the conversation there.

**Comment 3: check the sibling paths before merging.** Message regeneration is one of the features that commonly construct their own requests and silently drop the fallback configuration; retry buttons and tool-use continuations are two others. Please audit every place that builds a request and set the fallback explicitly at each entry point. Anthropic's migration guide and the `claude-api` skill can speed up adding fallbacks across the codebase.